**The Zoom Rooms endpoint inventory in the Zoom plugin**

The GitHub repository anthropics/knowledge-work-plugins contains a partner-built Zoom plugin, a Claude plugin for planning, building and debugging Zoom integrations. Its rest-api skill includes a reference file, `rooms.md`, that serves as the endpoint inventory for the Zoom Rooms API. The file mirrors the official Zoom API Hub OpenAPI document for Rooms, published at https://developers.zoom.us/api-hub/rooms/methods/endpoints.json, and gives `https://api.zoom.us/v2` as the base URL.

According to the file, its methods and paths are generated from the API Hub's `paths` object. That origin defines its job: discovering endpoints and taking inventory of them. The skill's `../examples/` folder has a different purpose. It shows orchestration patterns and is not the canonical source of path names.

The inventory lists 121 endpoint operations, where an operation is one HTTP method on one path. They are spread over 70 path templates and grouped under 10 tags:

| Tag | Operations |
|---|---|
| Workspaces | 33 |
| Zoom Rooms Content | 31 |
| Zoom Rooms | 20 |
| Zoom Rooms Location | 10 |
| Zoom Rooms Calendar | 7 |
| Zoom Rooms Tags | 7 |
| Visitor Management | 6 |
| Zoom Rooms Account | 4 |
| Zoom Rooms Devices | 2 |
| Room Apps | 1 |

Each row of the endpoint tables gives a method, a path, a summary and an operation ID. For scopes, the file sends the reader elsewhere: it notes that Zoom defines scope names per operation and frequently uses granular ones, and it says to check the API Hub operation page for the exact scopes before implementation.